**Q: HIPAA readiness is enabled. Does Anthropic's BAA now cover Claude Desktop on the Anthropic-managed Google Cloud provider?**

It doesn't. Anthropic's BAA (Business Associate Agreement) doesn't cover Claude Desktop when it runs on Claude Models on Google Cloud (Anthropic managed), the Claude API that Anthropic operates and bills through Google Cloud. The same exclusion applies to Claude Desktop on Claude Platform on AWS. Enabling HIPAA readiness doesn't change the answer for either provider.

In practice, PHI (protected health information) must be kept out of any Claude Desktop session that uses one of these two providers. With Claude Models on Google Cloud (Anthropic managed), conversations are sent to Anthropic and governed by Anthropic's Commercial Terms of Service.